**`tool_set_changed` showed up right after a failover. I only meant to change the model. What happened?**

Your failover path probably changed more than `model`. Under Claude's preserved thinking, the switch alone never fails the prefix check (the test that everything before a thinking block is unchanged), but a switch can carry a true edit with it. The usual culprit is a system prompt or tool list that gets re-rendered and stays that way after the switch. A fallback banner is one example, and a prompt keyed to whichever model responded last is another.

`tool_set_changed` points at the tool list. The other names reported for switch-triggered breaks are `system_rerendered`, `tool_schema_changed` and `predecessor_missing`. Check for prompts or tools that vary with the route, and for thinking filtered out on the switch.